At a marina-management startup, the replacement deployment with the new certificate setup is live. The developer expects the extra Docker Compose machine in the second office to follow along by itself, since it serves the same berth-booking tools to Claude.

It won't. On an MCP tunnel in Claude Enterprise, added Docker Compose hosts still use the first install's certificate authority (CA) after the second install is set up for a certificate option change. Each one has to be moved.

Wait until the second install passes the setup page's tool call test. Then, for each added host, remove the host and add it again from the second install, which is the new first host. Use that host's own name and directory for the work. Moving hosts comes before removing the first install.